Ingrid maintains her company's AI proxy and added a step that stamps every reply with an internal tracking number, overwriting the original. The proxy forwards to the Anthropic API, yet staff report that Claude for Excel won't search the web.

Her rewrite is the first thing to check. The Claude Office add-in connects to her LLM gateway with this setting:

```yaml
gateway_api_format: anthropic
```

On such a gateway, the add-in tells where requests go from the `id` in the gateway's response. That detection matters because web search needs a gateway detected as routing to Vertex AI, Microsoft Foundry or the Anthropic API, and code execution needs Foundry or the Anthropic API, each where the provider allows it. The gateway must pass the provider's response ID through unchanged, so Ingrid should remove the step that overwrites `id`.